**Q: Our architecture review wants knowledge dates and earliest end-of-life for each current Claude model. Can you lay them out?**

For each of these models, the reliable knowledge cutoff and the training data cutoff fall in the same month:

| Model | Both cutoffs | Retirement not sooner than |
| :-- | :-- | :-- |
| Claude Opus 5.6 | October 2026 | December 21, 2027 |
| Claude Sonnet 5.6 | October 2026 | December 21, 2027 |
| Claude Fable 5.2 | June 2026 | November 9, 2027 |
| Claude Haiku 5.5 | June 2026 | October 7, 2027 |

Add a note to your review that the retirement dates are earliest dates, and that they are Anthropic's commitment only on platforms Anthropic operates. Partner-operated platforms choose their own.